When your provider refuses the model that a Claude Code session uses, Claude Code may move to a different model of its own choosing. To prevent that substitution on Claude Code v2.1.285 and newer, set the environment variable `CLAUDE_CODE_DISABLE_MODEL_ACCESS_FALLBACK` to `1`. The startup model checks on Amazon Bedrock and on Google Cloud's Agent Platform are outside its reach, and a fallback can still happen during them.

```json
{
  "env": {
    "CLAUDE_CODE_DISABLE_MODEL_ACCESS_FALLBACK": "1"
  }
}
```